**`anthropic-workspace-id`: what is it, and when is it mandatory?**

It is a request header that tells the Claude API which workspace a request is for. Whether you must send it depends on how the Developer API key (the secret your code uses to call Claude) was set up in the Claude Console.

Each key has a **Scope** setting, chosen in the **Create key** dialog. If **Scope** was set to **Organization**, the option meant for a key that needs several workspaces, then every Claude API request made with that key has to name a workspace in `anthropic-workspace-id`. The requirement is per request, so naming the workspace on the first call doesn't cover later ones.